**Can you rely on Anthropic to announce a disconnection?**

You can't, so send your own notice whenever you end a customer's Linked billing connection in the Claude Platform OAuth beta. Clicking **Unlink** in the Claude Console produces no email to the customer at all. The routes that do produce one come with no promise that it goes out or arrives. When Anthropic does write, the recipients are the customer's Admin and Billing members, and the trigger is an unlink from your back end via the Claude API or `auth.claude.com`.